**Q: On-Call Kit setup: how many steps, and how long?**

Five phases, numbered from zero, going by the fictional web-shop example in Anthropic's oncall-kit repository (`examples/run1-webshop`): Phase 0 Discover, Phase 1 Mine, Phase 2 Interview, Phase 3 Validate and Phase 4 Install. That example puts total human time across all five at about 2 hours. It lists roughly 10 minutes for Discover, 40 for Mine, 20 for Interview and 30 for Validate. These figures describe one invented run for a checkout on-call channel, not measurements from a real team.